A two-person team making a gardening advice app hosts its agents on one machine with Docker Compose. One of them wants to see which agent-written background jobs are still open, and which sessions they belong to.

On self-hosted Claude Managed Agents, these jobs are workflow runs, produced by the beta feature dynamic workflows, in which an agent's script starts many agents. To list the open ones with their session IDs and run IDs, she runs this from the directory that holds `docker-compose.yml`:

```bash
docker compose exec cma-server sh -ec '
  case "$(uname -m)" in x86_64) plat=linux_amd64 ;; aarch64) plat=linux_arm64 ;; esac
  exec "/opt/cma-server/bin/$plat/cma-server" sched -config /etc/cma-server/config.yaml runs'
```

The `case` line selects the `linux_amd64` or `linux_arm64` binary to match the machine's architecture.